Two minutes after an administrator at a travel agency gave the booking team web search, an agent messaged him: "Still not there." He is about to rebuild the role from scratch.

Rebuilding isn't needed. On the Claude Enterprise plan, changes to a custom role may take up to 15 minutes to take effect, and members may need to refresh their browser. He should ask the agent to wait and then reload.

It is also worth confirming that the edit was saved. Editing means going to Organization settings > Roles, clicking the role, updating its name, groups, capabilities, permissions, connectors, or models, and clicking "Save role." The change affects all members in the groups assigned to that role. If the agency's tour guides share the same role through their own group, they receive web search as well.